**Getting a newly uploaded skill ready to test**

After uploading a custom skill to Claude, the first step in confirming that Claude loads it is to turn it on. Where you do that depends on the app. Desktop app users reach the list through the sidebar: **Customize**, followed by **Skills**, or by **Plugins** when that label appears instead. Anyone working in claude.ai can open the address claude.ai/customize/skills/yours, which lists their own skills. With the skill enabled, the next step is sending prompts that should trigger it.